A network engineer at a manufacturing firm is about to create the load balancer that developers' Claude Code clients will reach when they connect to Claude apps gateway on Google Cloud. Her draft plan is to create it first and see which address turns up afterwards.

The order should be the reverse. For a load balancer or an Ingress in front of Claude apps gateway, she reserves an internal IP address first and then creates the front end with that address. This applies both to an internal Application Load Balancer in front of Cloud Run and to an internal GKE Ingress of class `gce-internal`.

That address also goes into `gateway.yaml`, under `listen.trusted_proxies`, the list of peers whose `X-Forwarded-For` header the gateway honors. For a load balancer in front of Cloud Run:

```yaml
trusted_proxies: [169.254.0.0/16, <your-proxy-only-subnet-cidr>, <your-load-balancer-ip>]
```